Enterprise Frontier Safeguards (EFS) on Amazon Bedrock is not currently available to an organization whose company has a Business Associate Agreement (BAA) with Anthropic. The condition concerns the agreement with Anthropic itself: when it exists, the organization cannot currently use EFS on this platform. EFS on Bedrock is in beta and is accessed through AWS.